**Q: Beginner question: the sample Okta rule for Claude API federation has an `audience` line in it. What does that line actually do for me?**

That line makes Anthropic turn away tokens that Okta issued for a different audience. The audience is the intended recipient of a token, carried in its `aud` claim. For Workload Identity Federation (WIF), you set the audience on your Okta custom authorization server to `https://api.anthropic.com`, then match the same value in the federation rule, which is the Anthropic-side object that decides which tokens can be exchanged:

```json
"match": {
  "subject_prefix": "0oa1b2c3d4e5f6g7h8i9",
  "audience": "https://api.anthropic.com"
}
```

Keep `subject_prefix` next to it, set to your service app's full Client ID, because a rule without it matches every service app on that authorization server.